Before lunch, a developer at an auto parts lookup service wants a yes or no from Anthropic on the Amazon S3 bucket, key and roles that she just built. She has sketched a helper that uploads a description of each resource.

No description is needed. In Enterprise Frontier Safeguards (EFS, in beta), an External Storage is Anthropic's record of your bucket, and the Admin API's activate request takes only that record's ID. With the Python SDK:

```python
import anthropic

client = anthropic.Anthropic()

storage = client.beta.organization.external_storage.activate(
    "estrg_01SDCCSbTxrXDpWc1phhtcfK"
)

print(storage.status.type)
```

The request has no body. While it runs, Anthropic checks the bucket, its KMS key, and the roles for Sealed Safety Data. When every check passes, the printed value is `available`, and the bucket is ready to attach to a workspace.